A film festival's screening planner, built on Claude Managed Agents, has a main conversation, several helper agents that check venues, and workflow runs that assemble the schedule. Davide started hunting for a way to configure each helper so that none of them stalls on a slow venue lookup.

One session field does it. Setting `async_tools` at creation, which lets agents keep working while calls run, covers the primary thread, the subagents (those helpers) and the threads of workflow runs. In Python:

```python
session = client.beta.sessions.create(
    agent=AGENT_ID,
    environment_id=ENVIRONMENT_ID,
    async_tools={"type": "enabled"},
)
```

Waiting calls from all of these threads reach the session stream as they come, so Davide's client should answer each one when its event arrives. Two kinds of thread fall outside the setting: an advisor's thread and an outcome evaluation's thread.